Minutes before leaving the office, a developer on a museum audio-guide app gives Claude a long job in a chat: rewriting hundreds of exhibit descriptions. On the bus he realizes the instructions were wrong and tries to stop it from his phone, which is on mobile data.

He can't. His company uses the Claude Enterprise IP allowlist (beta), and mobile data isn't a listed network. From outside the list, a user can't open or control the chat.

Being blocked doesn't end the work, either. When Claude is working on a task in a chat at the moment a user is blocked, that task can continue for up to 24 hours. To open the chat and redirect it, he has to connect through a listed network, such as the office or a VPN whose address is on the allowlist.